**Choosing which browser handles the login**

Consultant Yuki keeps client accounts in a separate browser from her default one. When she signs Claude Code in to a client's error tracker, she wants a link she can open in the right browser, rather than having the default one launched for her.

The `--no-browser` flag of `claude mcp login` does this. That command runs the OAuth flow for a configured MCP server, an outside tool linked to Claude Code through the Model Context Protocol. It prints the authorization URL on its own when no local browser is available, and the flag forces that URL prompt even when a local browser is detected:

```bash
claude mcp login sentry --no-browser
```

Yuki opens the printed URL where she likes, logs in, and pastes the full redirect URL from the address bar back at the prompt. That paste step needs an interactive terminal.